**People on my team say "alias" and "snapshot" when discussing Claude model names, and I nod along. Where is this naming actually spelled out?**

Read "Model IDs and versioning" on Claude Platform, at https://platform.claude.com/docs/en/about-claude/models/model-ids-and-versions. That page explains how model IDs, aliases and pinned snapshots work, which covers both terms your team uses.

A model ID is the string that identifies a model on a given platform, and it can differ between platforms. Claude Sonnet 5.6 is `claude-sonnet-5-6` on the Claude API, Microsoft Foundry, Claude Platform on AWS and Claude Models on Google Cloud (both Google managed and Anthropic managed). On Amazon Bedrock (bedrock-runtime) the same model is `global.anthropic.claude-sonnet-5-6`. For how aliases and pinned snapshots relate to IDs like these, go to the versioning page.